Submission to the Claude Connectors Directory lets an organization put its MCP server forward for review and inclusion in the catalog used by claude.ai, Claude Desktop, Claude Mobile, Claude Code, and Cowork. The process has three steps. The organization reviews the submission guidelines, makes sure the server meets security and compatibility standards, and then submits it in the developer portal.